**`createMemoryState()` in the Chat SDK × Managed Agents quickstart**

`createMemoryState()`, used in `src/bot.ts` of the Chat SDK × Claude Managed Agents quickstart (anthropics/claude-quickstarts), holds only internals of Vercel's Chat SDK: message dedup and locks. It holds no conversations. One setting stops the adapter from caching message bodies in that state as well:

```
persistMessageHistory: false
```

The server therefore keeps no conversation data. The live transcript sits in the browser, and the durable transcript sits in the Managed Agents session.